After a successful trial of one research agent, a solutions architect at an investment manager sketches a design in which a dozen agents hand work to each other through many branching steps. A colleague wonders whether that is too much to attempt at once.

Anthropic's financial services guide to building autonomous AI agents supports the direction and advises a gradual start. In Phase 2 of its roadmap, the strategic expansion phase, it recommends progressing from single agents to teams of agents. Its example is letting research agents feed portfolio construction agents. It also says to start with simple workflows before attempting complex orchestration, meaning the coordination of several agents' work.

Applied to the architect's design, the next step is a simple handoff, such as the research agent passing its output to a portfolio construction agent. The larger design comes later.